A bootcamp student opens the Claude Cookbook notebook "Prompting Claude for 'JSON mode'" (published March 3, 2024) and sees this line:

```python
MODEL_NAME = "claude-haiku-4-5"
```

Thinking the name is just out of date, he changes it to Claude Haiku 5.5. The cells that start Claude's reply for it now fail with a 400.

The older model was chosen on purpose. The notebook demonstrates assistant-message prefill, meaning a request whose last message is a partial assistant reply, and the legacy Claude Haiku 4.5 is the only model that accepts it. Current models reject such requests, Claude Haiku 5.5 included, along with Claude Opus 5.5, Claude Sonnet 5.5 and Claude Fable 5.1.

To run the Python notebook as written, he keeps `claude-haiku-4-5`. On a current model, structured outputs (`output_config.format` with a JSON schema) provide guaranteed JSON.